**Will a variant carrying a WARNING badge be left out of the charts in my hillclimb report? I'm worried about comparing incomplete data.**

It stays in. The badge is an annotation, and the flagged variant still appears in the tables and charts of `report.html` like any other. The badge is triggered by the variant's `suspicious.note` field in the hillclimb state (schema v2), and hovering over it displays the text of that note. Read the note to learn why the variant was flagged, then weigh its numbers accordingly, since the report does not exclude them for you. If you write your own adapter, setting `suspicious.note` on a variant is how you produce this badge.